Two engineers on a weather-alert service compare their code for getting schema-shaped JSON from Claude. One wrote hers in November 2025 and the other wrote his in February 2026, and the parameter sits in a different place in each request. They want to know which to standardize on.

Both are using structured outputs, the Claude API feature that makes responses conform to a schema. On January 29, 2026, when it left beta on the Claude API for Claude Sonnet 4.5, Claude Opus 4.5 and Claude Haiku 4.5, the parameter moved:

```
before: output_format
after:  output_config.format
```

The newer location, `output_config.format`, needs no beta header and is the one to adopt. Existing beta users could continue using the beta header during the transition period; structured outputs had launched with `structured-outputs-2025-11-13`. On Amazon Bedrock and Microsoft Foundry the feature remained in beta at that date.